An earlier first sign of activity on screen does not prove that the answer comes sooner, because a display setting can delay the answer. For that reason three timings are kept side by side in a Claude API application: time until the user first sees anything as the main one, then time to first text and time to finish. This is how to measure a change to streaming or to thinking display (what streams while the model thinks). An eval of the application's results accompanies the timings, just as with every other latency change.